The Claude Code security scan, a check of a startup's codebase against the compliance frameworks and standards its target market requires, can help a founder prepare for an independent security assessment. Anthropic's Founder's Playbook makes this point for founders who are approaching enterprise contracts or international markets, and it places the moment in the Launch stage, the phase that comes after the MVP.